# Questions and answers: removing access through the directory in Claude for Government

**Does taking someone out of a mapped group remove their seat tier?**
No. A seat tier, the named access level that sets a user's Claude models and usage limits, stays with the person after they leave the directory group mapped to it. Deleting the group's mapping has the same result. They hold the tier, with its models and spend limits, until an owner or another mapping moves them. Where the tier has a seat limit, a reconciliation (the pass that applies directory pushes to the user list) can move them too.

**What frees the seat?**
Deactivating the user in the directory deactivates their linked Claude for Government account and releases its seat, unless provisioning refuses the deactivation.

**When does provisioning refuse?**
It will not deactivate a Primary Owner, and it will not demote one either. It will not deactivate the tenant's only active tenant administrator. It can also refuse for a user whose account is not yet linked to the directory.

**How is a departing Primary Owner deactivated?**
1. If they are the only Primary Owner, make someone else Primary Owner first.
2. Change the departing person's role on the **Users** page.
3. Have the directory send or resend the deactivation.

**What happens if a deactivated person returns?**
Reactivating them in the directory reactivates the account, provided a seat is free for them. Should the account stay deactivated, free a seat for them first, and then deactivate and reactivate them in the directory.